**I inherited a table full of Claude file IDs with no names attached. Is there a way in Python to find out what each one is?**

Yes, the Claude Files API returns a file's metadata when you pass its ID to `client.files.retrieve_metadata`. The object that comes back has fields including `filename` and `mime_type`, which tell you the file's name and content type.

```python
import anthropic

client = anthropic.Anthropic()

file_info = client.files.retrieve_metadata("file_011CNha8iCJcU1wXNR6q4V8w")
print(f"Filename: {file_info.filename}")
print(f"MIME type: {file_info.mime_type}")
```

Repeat the call for each ID in your table. With Anthropic Python SDK 0.124.0 or later, `client.files` works with no beta header, since the Files API has left beta.